"If my editor works inside the documentary's project in the morning and in a standalone chat after lunch, who pays for what?" A producer at a film company asked this of the developer building the production budget tracker.

The answer depends on where the usage happened. In a Usage and Cost Analytics API report that includes chat and session tags, the morning's usage sits in a claude.ai project, so it counts toward that project's tag value. The afternoon's usage sits outside any project, so it counts toward the tag value on that chat. A Claude Code or Cowork session outside a project follows the same rule: the value on the session is the one that counts.

Chat and session tags are labels, such as a cost code, for work outside projects. Reports that include them are a beta feature for eligible Claude Enterprise organizations.